Each time a model launches, a clinical researcher reads the published scores and still cannot tell whether it would handle his tasks any better. He spends an afternoon on casual trials and reaches no conclusion.

New models come out often, and their public scores say little about one person's work. "Set benchmarks for the progress that matters to you," a section of AI Fluency for Scientists (beta) on Claude Academy, gives him a repeatable way to measure whether AI is improving at the tasks he cares about. He builds his own benchmark, and when a new model appears he can tell in minutes whether it is better at his work. The section also has him decide in advance what he will do when it is.